On a train, a startup founder opens a quick session, describes her company's values, and asks for a voice guide. She never picked a folder to work in. Will the guide still be there next week?

Not as a file. In Tribe AI's Brand Voice plugin, the guideline-generation skill, which builds brand voice guidelines from documents, transcripts or direct input, normally writes its output to `.claude/brand-voice-guidelines.md` inside the user's working folder. When no working folder is set, the skill directs Claude to skip the file save and to tell the user that the guidelines will only be available in this conversation.

The save path has to be resolved against the working folder, and the agent's own current directory is not a substitute for it. The founder can use the guide during this conversation, but a saved copy requires a working folder to be set.